Availability, security, governance, and compliance make up the trust and infrastructure foundations that Salesforce customers depend on daily. The executive responsible for them is the company's President and Chief Trust and Infrastructure Officer, Meir Amiel. He is the subject of a Perspectives article that Anthropic ran on claude.com on December 18, 2026, an interview headlined "Salesforce's Meir Amiel on why safeguards belong in architecture."